**The `source` field of an image block (Claude Messages API)**

An image content block sent to `POST /v1/messages` has `type: "image"` and a `source` object in one of three forms. A `base64` source carries `data` and `media_type`, a `url` source carries `url`, and a `file` source carries `file_id`. With base64, `media_type` must be `image/jpeg`, `image/png`, `image/gif` or `image/webp`.

```json
{
  "type": "image",
  "source": {
    "type": "base64",
    "data": "<base64-encoded bytes>",
    "media_type": "image/png"
  }
}
```